**Why Claude Code verifies a Bash output path on every open**

A Bash command's output in Claude Code goes into a file under the tool's temp directory. A symbolic link, an extra hard link, or a moved directory could make that path lead somewhere other than the file Claude Code made, so the path is checked whenever the file is opened. If something is redirecting it, the operation is refused and no output is read or written through that path. The refusal shows up in the Bash tool result, in a form such as:

```text
task output swap refused (tasks dir moved or linked): ...
```